**`data/tls.crt` and `data/tls.key` on Docker Compose**

`data/tls.crt` and `data/tls.key` are the files you overwrite to renew your own server certificate on a Docker Compose install of a Claude Enterprise MCP tunnel. From the deployment directory, run this with `/path/to` replaced by the directory that holds the new files:

```bash
sudo cp /path/to/tls.key data/tls.key && sudo cp /path/to/tls.crt data/tls.crt
```

Stick to `cp`. A file replaced by `mv` or `install` isn't seen by the proxy.